A high-school physics teacher has written a folder of small programs for a classroom handheld, including his own startup file. He worries that copying them over will wipe out the startup file already on the device.

The m5-onboard skill, in the cwc-makers plugin of Anthropic's claude-plugins-official repository, handles this with `install_apps.py`. The script pushes a directory of `.py` files into `/flash/` through the paste-mode REPL, which sends multi-line code to the device's MicroPython prompt as one block. Before overwriting `boot.py`, it backs the existing file up as `boot_uiflow.py`, so the earlier version survives. When the bundle ships a root `main.py`, the script also writes the `boot_option` key in NVS, the device's key-value storage, setting `boot_option=2` so that `main.py` takes over the boot flow instead of UIFlow's launcher. He points it at his folder with `--src <path>`.